Members of a ski resort's staff can sign in to the lift-maintenance app in their browsers, but its connector in Claude never finishes connecting. An Owner pastes the address of the app's internal token service into a form in claude.ai, and the form refuses it.

The app's MCP server sits behind an MCP tunnel in Claude Enterprise, and the form is the Tunnel OAuth configuration. Its **Token endpoint** field accepts only two kinds of URL: one under `tunnel.anthropic.com`, or one on the origin of the **Authorization endpoint**. It rejects any other.

Since the usual cause of this symptom is a token endpoint that Claude can't reach, the resort routes the authorization server through the tunnel. The Owner then puts that route's tunnel hostname in **Token endpoint** and in any **Registration endpoint**. Members have to connect again afterward.